January 12, 2026 was the cutoff that Anthropic set for reaching its console at two addresses; afterward console.anthropic.com would automatically redirect to platform.claude.com. The overlap came from a September 16, 2025 renaming that unified the developer offerings under the Claude brand. Help content moved from support.anthropic.com to support.claude.com, and documentation moved from docs.anthropic.com to docs.claude.com. What had been Anthropic Help Center, Anthropic Docs, and Anthropic Console were now called Claude Help Center, Claude Docs, and Claude Console.